**Q: If I mark a workspace folder "Read only" for Claude Desktop, nothing Claude runs can modify it, correct?**

Not quite, because "Read only" covers Claude's file tools only. In the Code tab, commands, MCP servers and hooks can still change those folders and reach others. The mark is ignored on folders holding Claude Desktop's own data, such as a home folder, and it doesn't apply over SSH to Windows.

Enterprise plan owners find the control in Organization settings > Capabilities (beta, Claude Desktop 4.29.0 or later). Choose "Allow only the folders on the list," or turn it off to allow none. Marking a folder "Read only" stops Claude's file tools from changing files there. WSL and localhost SSH are blocked when folders are limited, and missing folders aren't created.